Receptionists at a chain of veterinary clinics want Claude to look up open appointment slots. The booking tools respond fine, but nobody gets past the login step, because the clinics' login service can be reached only from inside the company network.

The booking tools are an MCP server that Claude Enterprise reaches through an MCP tunnel, and the login service is that server's OAuth authorization server (the identity provider). When only your own network can reach the authorization server, members can't sign in from Claude. The fix is to send Claude's calls to the authorization server through the tunnel too, alongside the MCP traffic.

The clinics could skip this work only if three things were all true of the authorization server: it is public, the endpoint URLs it publishes are public, and no source-IP allowlist on it blocks Anthropic.